Step 4 of Anthropic's guide "How to prepare for AI-driven code modernization projects" is putting the prerequisites in place. The guide says much of it runs through teams outside the modernization: platform or infrastructure for the host, QA or release engineering for test capacity, and security and compliance for approvals. Each often has its own backlog or approval process, so the guide advises opening conversations as soon as requirements are identified, often while Steps 1 through 3 (target, certificate, and promotion policy) are still underway.